The user identifier `sub` isn't shared between OAuth apps in signing in with Claude (beta). For the same person, every app receives a different value. Running sign-in through two apps can therefore lead to two accounts for one user. Keep sign-in on a single production app for as long as the integration exists.